**`inquiry_state` and `bid_decision_state` in the claude-for-manufacturing intake form**

`inquiry_state` and `bid_decision_state` are two separate fields on the intake form contract (version 7) in Anthropic's claude-for-manufacturing plugin. The `customer-inquiry-intake` skill emits the form and `quote-build` consumes it. The first field tracks where an inquiry is in its own life: open, gone stale while waiting on the customer, or superseded by a revision. The second records whether a human has ruled on the inquiry. The contract treats them as different axes and warns that confusing them "is how a quiet customer silently becomes a no-bid."